Keiko's administrator has sent her an endpoint and credentials for the company's Amazon Bedrock setup. She wants the Claude app on her test Mac to use them, and she needs to know where the values go and how to make them take effect.

In single-machine setup of Claude Desktop on third-party (3P), they go in the window at **Developer → Configure Third-Party Inference…**, after Developer Mode is enabled. She enters the provider, endpoint and credential values, clicks **Apply Changes**, and then clicks **Save & Restart**. After the relaunch, the sign-in screen has an option to start in Claude Desktop on 3P with what she entered.

The same steps cover an LLM gateway, Amazon Bedrock Mantle, Claude Platform on AWS, Google Cloud's Agent Platform, Claude Models on Google Cloud (Anthropic managed), Microsoft Foundry, and the Claude API, each of which has its own guide.